**`source.type` of `"built_in"`**

`"built_in"` is one value of `source.type` on an RBAC Role in the Claude API's beta RBAC Roles API, which is available to Claude Enterprise organizations only. It means that Anthropic provisions the role. The organization's administrators cannot change a role with this value, and they cannot delete it.

```json
{
  "display_name": "Project Editor",
  "source": {
    "type": "built_in"
  }
}
```